**Q: How often does the Small Business plugin suggest checking in with a new hire during the first month?**

Anthropic's hiring-screener skill sets three checkpoints for the first 30 days, and all three go on the calendar before day one.

- **End of week 1:** whether the hire has what they need and what is unclear, while problems are still cheap to fix.
- **Day 14:** how the work is going from both sides, with the first real feedback flowing in both directions.
- **Day 30:** an honest read on fit, against the rubric that got the person hired.